A sales rep tells Julien, the team's systems administrator, that she has access to a Claude project nobody remembers sharing with her. Julien wants to tell deliberate shares from access that appeared on its own.

The Claude Compliance API answers this through the `basis` field of the `role_assignment_granted` activity in `GET /v1/compliance/activities`. When present, `basis` explains why the role was granted automatically rather than by someone sharing the resource; "meeting_invitee" is one example value. Otherwise the field is absent, as on a direct share or for the owner of an ordinary new project.

An empty `basis` needs a date check. Automatic grants recorded before the field existed (September 2026) omit it as well, so on an older entry its absence does not show that a person did the sharing. Julien reads `created_at` before drawing a conclusion.